The audience `api://AzureADTokenExchange` applies to tokens going into Microsoft Entra from Kubernetes. Entra fixes this value, and it is set on the federated credential of the managed identity when Azure Kubernetes Service (AKS) pods use Entra Workload Identity. It is unrelated to the app registration created to represent the Claude API audience. That registration's client ID, `<APP_ID>`, appears as `aud` in the v2.0 token Entra issues, and it is the value the Anthropic federation rule checks.